Serving clients and markets better and managing risk better are the improvements that Anthropic says Claude brings to leading financial institutions. The institutions it has in mind are banks, insurers, asset and wealth managers, and fintech companies. Anthropic's name for the offering aimed at these firms is Claude for financial services.